**Name that platform: a self-test on Claude refusal listings**

Each clue describes a platform's model list for classifier refusals, the responses that end with `stop_reason` set to `refusal` when a safety check declines a request. Choose from Amazon Bedrock, Amazon Bedrock (bedrock-runtime), Claude Platform on AWS, Claude Models on Google Cloud, and Microsoft Foundry hosted on Anthropic or on Azure.

1. I am the only one that names neither Claude Fable 5.1 nor Claude Fable 5 for the Messages API.
2. I list two APIs, and no Claude Mythos model under either.
3. I am an AWS route, and Claude Mythos 5.2 is on my Messages API list.
4. We are two routes with exactly one Claude Mythos model in common.

**Answers**

1. Microsoft Foundry (hosted on Azure). Both Bedrock routes, Claude Platform on AWS, Claude Models on Google Cloud and Anthropic-hosted Foundry include those two Fable models.
2. Claude Platform on AWS. Its Messages API entry is Available and its Managed Agents entry is Beta. Each names Claude Haiku 5.5, Claude Sonnet 5.5 and 5.6, Claude Opus 5, 5.5 and 5.6, and Claude Fable 5, 5.1 and 5.2.
3. Amazon Bedrock (bedrock-runtime). Claude Mythos 5.2 also appears for Claude Models on Google Cloud and Anthropic-hosted Foundry, and is absent for Amazon Bedrock, Claude Platform on AWS and Azure-hosted Foundry.
4. Amazon Bedrock and Amazon Bedrock (bedrock-runtime), which overlap on Claude Mythos 5.1. Claude Models on Google Cloud and Anthropic-hosted Foundry list that model too. Claude Platform on AWS and Azure-hosted Foundry leave it off.